A real-estate listing generator built on the Claude API got faster after a round of experiments. A month later, someone reviewing the results sees a good number beside one change and cannot tell how it was measured, or whether the speed came at the expense of something else.

In the measured latency search, a procedure for weighing many changes on an eval, the last column of the options table holds that context. The full header is:

`Option | What it moves | Status | Result: seconds, quality, cost | Note`

The Note column records two things. It names the route that measured the lever, and it states what a trade gives up. If one of the listing team's changes saves seconds while costing more per task, the figures go under Result, and the Note says that the trade gives up cost and which route produced the measurement.